**Worked example: scoping a language-tutoring app**

Lena is building a tutor on the Messages API through Claude Models on Google Cloud (Anthropic managed), where Anthropic runs the Claude API behind her Google Cloud project. She sorts each requirement by whether it depends on a beta feature.

*Students upload photographed homework and PDF worksheets.* Vision (images), PDF support and the Files API cover this. Multilingual support, message streaming, citations, search results, Agent Skills (custom and pre-built) and structured outputs with typed structured output helpers are available too. None of these is marked beta.

*Lessons stretch over many turns.* She has two compaction options, threshold and on-demand, and both are beta. Context editing, message threads and Resumable Messages are beta as well. Mid-conversation system messages are unmarked, while turn-scoped system messages and mid-conversation tool changes are beta.

*Grammar proofs need more reasoning than small talk.* Effort has no beta label, and neither do adaptive, extended, interleaved or preserved thinking, or turning thinking off. Per-message effort is beta, along with task budgets, thinking progress updates and thinking titles.

*The app must be traceable and handle refusals.* OpenTelemetry (API tracing and SDK tracing), SDK middleware, streaming refusals and classifier refusals are supported without a beta label, as is data residency. The three options listed under classifier refusals are beta: client-side fallback, server-side fallback and fallback credit. Enterprise Frontier Safeguards is beta too, including Enterprise Frontier Safeguards for customer traffic and the Safety Cases API.

Lena's first release uses the unmarked features only. Compaction, per-message effort and fallback go into a second milestone flagged as beta-dependent.